**On Claude Sonnet 5.5, how much of "A strict tool call is missing or cut off" is relevant?**

One piece of it is. That topic in Anthropic's "Troubleshooting structured outputs" guide for the Claude API describes only models later than Claude 5.5, with a single exception: the advice to run tools only when the stop reason is `tool_use`. Follow that advice on Claude Sonnet 5.5 too. If you use strict tools, meaning tools with `strict: true`, check that the response's `stop_reason` is `tool_use` before your code executes a call. The rest of the topic isn't a description of Claude Sonnet 5.5, Claude Mythos Preview or any other model with a version number of 5.5 or lower.